Matteo is building a dashboard that shows "before" and "after" for each edit to his university department's IP allowlist. His parser crashes because some updates lack the values he expected.

The `org_ip_restriction_updated` activity in the Compliance API (`GET /v1/compliance/activities`) includes each range field only when it is relevant:

- `ip_range` is the affected range as it stands after the change, such as "192.0.2.0/24". It is absent when the change was not to an individual range, and for activities recorded before the field was added.
- `previous_ip_range` is the range before the change. It is absent unless the range itself was changed.
- `ip_range_active` is true if the range is active after the change and false if saved but inactive. It is absent when the change did not turn the range on or off.

All three are optional and nullable, so Matteo's parser must tolerate missing and null values.